Voyage AI by MongoDB fills a gap that developers on Claude Platform run into: Anthropic does not offer an embedding model of its own. Embeddings are numerical representations of text that let software measure semantic similarity, and an application built with Claude has to get them from an outside provider. Voyage AI is one such provider, with a wide variety of models and capabilities. Its catalog includes rerankers and several kinds of embedding models: general-purpose, multimodal, contextualized, and domain-specific.